A community college's media coordinator has to report on the school's YouTube channel for the past three months. She wants to know which kinds of videos worked, and she wants a review only, with no drafts written and nothing altered.

In the vidIQ plugin for Claude, `vidiq-channel-audit` fits that request. According to the plugin's marketplace listing, it audits an authorized YouTube channel over 30, 60, or 90 days. It compares performance, formats, and portfolio patterns, then recommends evidence-led actions. It does so "without generating content or changing state," so the result is analysis and advice.

For her report, she picks the 90-day window, the longest of the three offered. The college's channel has to be authorized, since that is the kind of channel the audit covers.